**A size that passed early in a run can fail later**

Screenshots accumulate over a long desktop task, and once a single request carries more than 20 images, the Claude API holds every one to a stricter limit. An image the API rejects as too large for the model stops the whole run. No help comes from the SDK, which neither inspects nor shrinks images in Python or TypeScript. Scaling therefore belongs in your subclass of the beta class `BetaAbstractComputerToolset20260801`, applied to each image returned by `screenshot` and `zoom`.